Halfway through setting up keyless sign-in for her open-source library's security scans, Mei hits form fields asking for numbers and an identity string that she has never seen on her repository page.

The Claude Security Plugin's GitHub Action needs three values for workload identity federation and for the cloud providers: the repository's OIDC subject (the identity string that the sign-in matches), the owner's numeric ID and the repository's numeric ID. Two `gh` commands print them:

```bash
gh api repos/OWNER/REPO/actions/oidc/customization/sub --jq .sub_claim_prefix
gh api repos/OWNER/REPO --jq '.owner.id, .id'
```

With `OWNER` and `REPO` replaced by her own names, the first command prints `<subject>`. The second prints `<owner-id>` and then `<repo-id>`. Mei keeps all three at hand, since the setup steps in the plugin's CI guide refer to them by these placeholders.